A business development analyst at a small biotech company spends part of each week answering the same three questions: which medicines are in development, which studies are testing them in people, and which companies have signed agreements around them. She already works in Claude and wants that kind of information available there.

The plugin that matches this need is AdisInsight, which is listed in the Claude marketplace. Its listing describes it as an MCP server by Springer Nature "for drug development pipeline, clinical trials, and deals intelligence." Those three areas line up with her three questions: the pipeline for medicines in development, clinical trials for the studies, and deals for the agreements.

To get it, she opens the listing at https://claude.com/marketplace/plugins/adisinsight and selects "Add to Claude," which opens in a new tab.